**Turning features off and running commands through console JSON**

Switching off a Claude Code feature from the Enterprise Admin Console takes the value `true` in the JSON on the **Claude Code** page. Examples are `disableWorkflows`, `disableBundledSkills`, `disableSkillShellExecution`, `disableClaudeAiConnectors`, and the hook controls `disableAllHooks` and `allowManagedHooksOnly`.

```json
{ "disableClaudeAiConnectors": true }
```

Running the organization's commands on developers' computers carries extra conditions: the computer must accept that organization's commands, and Claude Code must be version 2.1.336 or later. When both hold, any value valid in `managed-settings.json` works for the two command settings, `hooks` and `statusLine`.